**Key points of the Zoom plugin's session join pattern**

The session join pattern in the Zoom plugin (partner-built, anthropics/knowledge-work-plugins) closes with key points for Zoom Video SDK web apps. Three of them go beyond call order. The first, "Event-driven", says to set up event listeners to handle participant video. The second, "Mid-session join", says the app must manually render the videos of participants who are already present. The third, "Error handling", says that join errors should be handled gracefully.